**Q:** Numbering the steps "Step 1, Step 2" is enough for the math-olympiad skill's write-ups, isn't it?

**A:** Numbers alone fall short. The Presentation Pass Prompt, used by the math-olympiad plugin in Anthropic's claude-plugins-official repository to rewrite verified proofs, says to number steps and also name them, as in "Step 3: Fourier inversion and translation invariance." It calls the name a promise to the reader about what the block accomplishes. Reductions must be signposted explicitly too, with phrases like "We are reduced to showing that…". The stated aim for the finished write-up has two readers in mind: a strong grad student could reconstruct every suppressed detail, and a professor could skim the step names alone and nod.